**Timeline of a recording in the Zoom plugin's Raw Audio Capture example**

This sequence follows the C++ code for the Zoom Video SDK on Windows that ships in the Zoom plugin of Anthropic's knowledge-work-plugins repository.

**At compile time.** The header for the `AudioCapture` class includes `zoom_video_sdk_delegate_interface.h` and uses the `USING_ZOOM_VIDEO_SDK_NAMESPACE` macro.

**At construction.** `MyDelegate`, a class derived from the SDK's callback interface `IZoomVideoSDKDelegate`, creates the recorder:

```cpp
MyDelegate() {
    m_audioCapture = new AudioCapture("audio.pcm");
}
```

**As audio arrives.** The delegate passes mixed audio (all participants combined) to `OnMixedAudio` and one-way audio (a specific user) to `OnUserAudio`. By the example's account, buffer sizes vary per callback but typically run 640-1280 bytes, or 20-40 ms of audio.

**On the first mixed callback.** `OnMixedAudio` logs the sample rate and the channel count and keeps both in member variables.

**On every mixed callback.** A counter goes up by one, and each time it reaches a multiple of 500 the method prints its progress.

**At teardown.** The delegate's destructor runs `delete m_audioCapture;`. That invokes the `AudioCapture` destructor, which locks the mutex, closes the output file, and reports the count, the sample rate and the number of channels.

**Afterwards.** If the capture was mono, the raw PCM file can be played back with FFplay:

```cmd
ffplay -f s16le -ar 32000 -ac 1 audio.pcm
```